"Talk instead of type with Claude in more apps and languages" is an Anthropic product update about using speech with Claude. It names three things that users can do: dictate in almost any app on their computer, have Claude help them write, and translate conversations out loud. Anthropic's wording for dictation is "almost any app," which stops short of every app.